Without a shared convention, a user could install a Model Context Protocol (MCP) server from a registry and never learn that a companion skill, a directory of workflow instructions for agents, teaches how to use it. Versioning, discovery and installation would each happen apart for the server and for the skill. This problem is called fragmented distribution, and addressing it by serving Agent Skills over MCP was a stated aim of SEP-2640, the Skills Extension proposal created on 2026-04-23 and since finalized.